**`create_sdk_mcp_server()`**

`create_sdk_mcp_server()` in the Python Agent SDK creates an in-process MCP (Model Context Protocol) server that runs within your Python application. It takes `name`, a unique identifier for the server; `version`, a string defaulting to `"1.0.0"`; and `tools`, a list of functions created with the `@tool` decorator, defaulting to `None`. The return value is an `McpSdkServerConfig` object, which can be passed to `ClaudeAgentOptions.mcp_servers`.

```python
def create_sdk_mcp_server(
    name: str,
    version: str = "1.0.0",
    tools: list[SdkMcpTool[Any]] | None = None
) -> McpSdkServerConfig
```